For AI assistance to enhance rather than disrupt the workflows a team already has, an agentic coding solution connects to more than the developer's own tools. Project management systems, testing platforms and monitoring systems are also within scope, so that integration covers the whole software delivery lifecycle. Anthropic describes integration this way in its Code Modernization Playbook.